The release pipeline at a beekeeping-records app builds stack names from the git branch, which yields names like `hive-storage-main`. Anthropic's bucket template goes through the same pipeline, and the job fails with a message about `Fn::Select`.

The Enterprise Frontier Safeguards (EFS) CloudFormation template requires the stack to be named `anthropic-storage-<RoleDigest value>`, where `RoleDigest` is the 20-character parameter that makes the stack's role names its own. The error means that the name does not fit. Nothing was changed, so the fix is to put the right value in both places:

```bash
aws cloudformation deploy --stack-name anthropic-storage-<RoleDigest value> \
  --region us-east-1 --template-file <this file> \
  --capabilities CAPABILITY_NAMED_IAM \
  --parameter-overrides OrganizationId=... BucketName=... RoleDigest=<RoleDigest value>
```

If the team already has a stack under some other name, that stack cannot take this file. They should keep it as it is and contact Anthropic.